**How long does a leaked signing key stay dangerous?**

A laptop belonging to an operator at a car rental company is stolen, and it held a copy of the signing key for the company's self-hosted Claude Managed Agents server. That server uses workload authorization grants (beta): it signs short-lived JWTs that identify agents and trades them at authorization servers for OAuth access tokens.

The short lifetime of each grant offers little comfort here. Whoever holds the signing key can sign as any agent, whether the fleet agent, the billing agent or another. The leaked key keeps working until every authorization server drops it. If the company's agents use two authorization servers and only one removes the key, the thief can still trade grants at the other. The operator needs the owner of each authorization server to drop the key.